Someone who wants to hand off a task without leaving a team conversation can tag Claude in the thread and describe the job. The result comes back to that same thread, and the requester is tagged so they stay in the conversation, whether to ask for a revision or pass the thread to a colleague. To do the work, Claude draws on the channel's messages and files along with whatever tools the team has connected. This is the usual way a task starts in Claude Tag.